**Handling a request for a missing document in an MCP tool**

Suppose Claude calls a document tool with an ID that the server doesn't hold. The tool function should detect this before it touches the data. In version 1 of the MCP Python SDK, error handling integrates naturally with the language, so the function raises a standard exception. Below, `mcp` is the `FastMCP` server, `docs` maps IDs to content, and the exception is `ValueError`.

```python
@mcp.tool(
    name="read_doc_contents",
    description="Read the contents of a document and return it as a string."
)
def read_document(
    doc_id: str = Field(description="Id of the document to read")
):
    if doc_id not in docs:
        raise ValueError(f"Doc with id {doc_id} not found")

    return docs[doc_id]
```